Getting lost deals in front of Claude for competitive analysis can happen automatically. Battlecards, which are sales reference cards about individual competitors, draw on closed-lost deals, and Claude can retrieve those deals itself when it has access to the system that stores them. The way to provide that access is to connect the team's CRM to Claude, for example HubSpot or Salesforce, before asking for the battlecards.